# How to upgrade the Anthropic Python SDK from 0.x to v1

These steps move a project from a `0.x` release of the Anthropic Python SDK (the `anthropic` package) to version 1. They apply to that jump only. The upgrade to version 2 of the SDK has a separate migration guide in the Claude API docs, while the migration guide kept in the `anthropic-sdk-python` repository describes the earlier move from `0.x` to v1.

**1. Check the interpreter.** Version 1 needs Python 3.10 or newer, because the minimum supported version rose from 3.9 to 3.10. A project still on Python 3.9 has to move its interpreter first. Nothing else in the environment has to change. In particular, there is no need to touch Pydantic, since Pydantic v1 and Pydantic v2 are both still supported.

**2. Install version 1.** The version range below selects a 1.x release and excludes version 2:

```sh
pip install --upgrade "anthropic>=1,<2"
```

**3. Update the code.** Version 1 contains breaking changes, so installing the package is only part of the work. If you use Claude Code, the quickest route is to let it make the edits. Open the project in Claude Code and run:

```text
/claude-api upgrade python
```

**4. Review the diff.** Read through the changes that Claude Code made before you keep them. Without Claude Code, you make the same edits by hand, working through the breaking changes in the repository's v1 migration guide.